Finding that your own certificate authority (CA) was revoked matters in a Claude Enterprise MCP tunnel check only after unknown items are ruled out. If a certificate or token has no cluster or host using it and no Owner who recognizes it, that case is the one to follow, and the revoked-CA case is not. This first-match order governs the step "Compare the list with the tunnel's page," which the Owner performs.